**`remaining` belongs on every request after compaction**

`task_budget.remaining` is the field that resumes an advisory token countdown after your own code compacts the message history, such as by summarizing earlier messages. Once computed, the value should be passed on every request, not only the one that compacts. When omitted, `remaining` defaults to `total`, and the server has no memory of spend from before the compaction. Task budgets are set in `output_config` on the Claude API, in beta with the header `task-budgets-2026-03-13`, for supported models such as `claude-opus-5-6`.